Suppose a user attaches a spreadsheet and pastes a long passage into a chat in the unified Claude experience, and the chat continues in a cloud session. A reviewer reading only that `cowork_remote` session's messages through the Claude Enterprise Compliance API sees neither item in the user's message, and usually no hint that anything is absent. Both turn up in the matching chat record from the chat endpoints, under its `files` field.